Devon is writing a thin HTTP wrapper by hand and has the JSON body ready for setting up a new agent environment. He is unsure which Anthropic-specific lines belong at the top of the request.

The Claude API's Create Environment endpoint, `POST /v1/environments`, is in beta and takes three optional headers. `anthropic-version` is a string. `anthropic-beta` is an array that names the beta version or versions to use. `anthropic-workspace-id` is a string. Anthropic's example request for this endpoint sets the beta value to `managed-agents-2026-04-01`:

```bash
curl https://api.anthropic.com/v1/environments \
    -H 'Content-Type: application/json' \
    -H 'anthropic-version: 2026-10-21' \
    -H 'anthropic-beta: managed-agents-2026-04-01' \
    -H "Authorization: Bearer $ANTHROPIC_API_KEY" \
    -d '{"name": "wrapper-test"}'
```

Devon's wrapper can expose all three as settings, adding `anthropic-workspace-id` only on calls where he has a value for it.